Wanting numbered steps or bullets in a response while the prompt still says not to use lists is a conflict worth resolving. It matters with Claude Sonnet 5.6 in particular, because that model sticks very closely to the formatting instructions it is given. The fix is to delete the anti-list rules whenever lists are what you want from Claude Sonnet 5.6.